**Q: Cache reads on my Claude API app fell after I tweaked some request settings. How do I find the culprit without diffing payloads by eye?**

Use cache diagnostics, which shows where the prefix diverged. The Claude prompt cache relies on a byte-exact prefix match across tools, system prompt and messages, so the point of divergence tells you where to look for the change that broke it.

You already did the first half of the routine by noticing the drop. Make it a habit: after any cache-invalidating change, such as one to `effort`, the system prompt or a tool definition, confirm that cache reads have not dropped, and turn to cache diagnostics if they have.